Remote sales reps at Grace's company like swapping the scene behind them during client calls. She is building a picker for their Windows app that shows a thumbnail and caption for each option and marks the one in use.

In the Zoom Video SDK for Windows, each virtual background option is an `IVirtualBackgroundItem`. The Zoom plugin's Windows API reference, in a partner-built plugin in anthropics/knowledge-work-plugins, lists four methods on it. `getImageFilePath()` returns the image's file path and `getImageName()` its name, both as `const zchar_t*`. `getType()` returns a `ZoomVideoSDKVirtualBackgroundDataType`, the kind of background the item is. `isSelected()` returns a `bool`.

Grace can load each thumbnail from `getImageFilePath()`, caption it with `getImageName()`, group entries by `getType()`, and draw a highlight around the item whose `isSelected()` returns true.